**Q: My understanding is that the TRES invoice matching skill looks up live data before it proposes any change, even if that slows things down. Correct?**

Correct. The `tres-invoice-bill-matching` skill in the TRES Finance plugin for Claude Code has a ground rule named "Read before write." It tells Claude always to fetch the current state of three things before showing a change summary: the transaction, the invoice or bill, and the payment account. The skill gives its reasoning in one line, "Surprises are worse than slow." The summary you are asked to approve is therefore meant to rest on freshly fetched records for all three, and the extra lookup time is accepted as the cost.